**Which version are you on? Four changes to Claude Code session recovery**

The same failure can look different depending on the installed Claude Code version. These four changes affect resumed and background sessions.

*v2.1.216, missing custom agents.* Earlier versions gave no warning when a resumed session's custom agent couldn't be found. They continued as the default agent. Their lookup also covered only the directory you resumed from, so resuming elsewhere lost any project-scoped agent.

*v2.1.246, opening a session too early.* Opening a background session you had just dispatched, while its process was still starting, could stop it in earlier versions and show `Session <id> was stopped while the respawn was in flight`. Opening at that moment now waits for the process. The message itself still appears when another Claude Code process, such as `claude stop` in a second terminal, stops a session during its restart. The session stays stopped, and if you didn't stop it, reopening its row in agent view or running `claude respawn <id>` restarts it.

*v2.1.295, stopped loops.* A self-paced `/loop` in a background session stops when the process ends during a wait and the wakeup comes due before the next process starts. Earlier versions gave no notice. A notice now reports how overdue the wakeup was. The missed wakeup doesn't fire late. Reply with something like `keep the loop running` to continue, or do nothing if you're finished.

*v2.1.302, missing gateways.* A background session dispatched, woken or restarted from another folder while `ANTHROPIC_BASE_URL` was set to your LLM gateway may not get the gateway's address, and its requests then fail. Earlier versions showed a sign-in error such as `Not logged in · Please run /login`. The message now begins "No LLM gateway" and names the folder.